# Pairing session: adding a second server whose tool names clash

*Two engineers maintain a Claude Managed Agents deployment (beta, header `managed-agents-2026-04-01`). Their `claude-opus-5-6` agent uses custom tools, which a Python SDK worker in a self-hosted sandbox forwards to internal MCP servers.*

**Ines:** The billing server has `get_record`, and the CRM server that we already wrap has `get_record` too.

**Tomas:** One agent can't have both under that name, because custom tool names are unique within an agent. We write the billing wrapper ourselves, give it a prefixed name, and have it call the server's original `get_record`.

**Ines:** I was going to use `mcp__billing_get_record`.

**Tomas:** The `mcp__` prefix is reserved, and so is `ant__`.

**Ines:** What about `billing.get_record`?

**Tomas:** A dot isn't allowed in a tool name. We get letters, digits, underscores, and hyphens, from 1 to 128 characters. This one fits:

```json
{
  "type": "custom",
  "name": "billing_get_record",
  "description": "Fetch a billing record by ID.",
  "input_schema": {
    "type": "object",
    "properties": {
      "record_id": { "type": "string", "description": "The record ID" }
    },
    "required": ["record_id"]
  }
}
```

**Ines:** Billing also exposes a tool called `read`.

**Tomas:** That matches a built-in agent tool, which is forbidden, as `bash` would be. It needs a new name, such as `billing_read`.

**Ines:** Their team plans to change the tool list next month. Does our wrapper follow along?

**Tomas:** Only after two actions from us. We declare the tools again, either on the agent or on an idle session through an update to the agent configuration. After that we restart the worker.